**Overheard at the whiteboard: "Can't we just return an error?"**

Two engineers were discussing the AI security server that answers Inference hooks requests for their Claude Enterprise organization.

**Dana:** If a frame shows up with a top-level `type` we've never seen, I'd send back a 400. That blocks it safely.

**Ravi:** It isn't a block. A non-200 status is a webhook failure, and so is a redirect, a timeout, an unreachable endpoint, or a body that's oversized or can't be parsed. None of those turns into a deny. Our failure handling setting chooses between blocking the request or file and letting it through uninspected.

**Dana:** One odd frame failing seems tolerable.

**Ravi:** Until the new event type arrives steadily. Sustained failures attributable to our server trip the circuit breaker. Enforcement ends, Anthropic quits contacting us, and failure handling takes over for all requests.

**Dana:** For that kind of frame only, surely?

**Ravi:** There is one breaker for prompt, tool call and file frames together. Failing file frames alone could switch off prompt and tool call checks. The **Test connection** prompt is left out of the count.

**Dana:** Would we notice?

**Ravi:** The Activity Feed gets a single `inference_hooks_circuit_breaker_tripped` activity for the trip. Per-request Inference hooks activities aren't recorded while it stays tripped.

**Dana:** Then what do we send for an unknown event?

**Ravi:** HTTP 200 with this body:

```json
{
  "action": "allow"
}
```

One warning: that fallback waves through every file until we write file frame rules, so those ship before an Owner enables **Check files**.